**Q: I assumed Claude Code team memory was a simple on/off switch, so I typed it as a boolean in my Claude Compliance API client. Now parsing fails. What does the field hold?**

It holds a mode string rather than a boolean. The `claude_code_team_memory_mode` update, an entry in the `updates` array of a `ClaudeOrganizationSettingsUpdated` activity from `GET /v1/compliance/activities`, records a change to the organization's Claude Code team memory mode. Its `current_value` and `previous_value` are each one of `"all_org_members"`, `"github_repo"`, `"off"`, `"specific_groups"` or `"unspecified"`, or null. Note that off is the string `"off"`, not `false`:

```json
{
  "type": "claude_code_team_memory_mode",
  "current_value": "specific_groups",
  "previous_value": "off"
}
```

Type both fields as an optional, nullable five-value enum.